**`f"{call.name} failed: {error}"` and `"(no output)"` (Python)**

`f"{call.name} failed: {error}"` is the text that the Python reference client for Claude Managed Agents async tools sends when a custom tool, meaning the developer's own code, raises an exception. It travels in a `user.custom_tool_result` with `is_error` True, and the agent reads it. The reply goes out despite the failure because the call waits until it has an answer. `"(no output)"` fills the text when the tool succeeds but returns nothing.

```python
try:
    text, is_error = run_custom_tool(call) or "(no output)", False
except Exception as error:
    text, is_error = f"{call.name} failed: {error}", True
```